**A digest starting with `c146ff0f` in a tunnel's `.env` file**

Say the `.env` file in the deployment directory of a Claude Enterprise MCP tunnel on Docker Compose contains this value:

```text
sha256:c146ff0fe686494319ef97252d598165e0ae04f75ab0be15b1639bb4db176593
```

Digests in that file are how a Compose deployment is traced to its release. This one points to release 3.0.0 of the tunnel stack, from December 15, 2026, which shipped it as the digest of the proxy image, `tunnel-gateway` `v1.0.0`.